`client.messages.count_tokens` in the Anthropic Python SDK accepts a `thinking` parameter and conversations that contain thinking blocks. An assistant turn's `content` can hold a `thinking` block, with `thinking` and `signature` fields, followed by a `text` block. This call counts a three-message conversation on `claude-opus-5-6`, with placeholders for the block values:

```python
client = anthropic.Anthropic()

response = client.messages.count_tokens(
    model="claude-opus-5-6",
    thinking={"type": "adaptive"},
    messages=[
        {"role": "user", "content": "Are there an infinite number of prime numbers such that n mod 4 == 3?"},
        {
            "role": "assistant",
            "content": [
                {"type": "thinking", "thinking": "...", "signature": "..."},
                {"type": "text", "text": "Yes, there are infinitely many prime numbers p such that p mod 4 = 3..."},
            ],
        },
        {"role": "user", "content": "Can you write a formal proof?"},
    ],
)

print(response.json())
```

The response has the form `{ "input_tokens": 88 }`.